Company details that were already entered in another `-legal` plugin need not be typed again for litigation-legal: Claude is instructed to copy a populated `## Company profile` block across. Otherwise it asks for the entity, its industry, whether it is public, private or a subsidiary, whether it is regulated, core jurisdictions, headcount, legal team size and the counsel's own name and reporting line. It also asks when to involve the general counsel (GC), CFO, HR lead, Comms, CISO and Board lit/audit chair. This step is Pillar 0 of the in-house path in the `/cold-start-interview` skill of anthropics/claude-for-legal.